Midway through a security audit, a dependency scanning agent receives a summary of its conversation while a long scan is unfinished. The developer's habit is to throw away everything before the summary and carry on as usual.

This agent runs on a Messages API message thread (beta header `message-threads-2026-08-12`, a short-lived server-side conversation) and sends the `compact_20260112` edit, compaction at a token threshold, in the one form allowed on a thread. The summary arrived in a `compaction` block, and the scan is an async tool call still running at that block. For that case, the next requests change as follows:

- Drop the `thread` field and send the full conversation.
- Keep sending the `compact_20260112` edit.
- Keep the messages that came before the block.
- Pass the `compaction` block back after those messages.

Stay without `thread` until a later `compaction` block has a summary and no call is running at it.